**Who can log in, and who gets blocked, after the upgrade**

A nonprofit's grant-writing tool lets staff sign in with Google accounts. A small internal document service checks the tokens that agents present and turns away certain subjects. Both pieces need review when self-hosted Claude Managed Agents is upgraded to 0.20.0 from 0.17.0 or earlier.

Google is an issuer, a provider of sign-in tokens, that other organizations share, and so is GitHub Actions. A deployment with a shared issuer must limit who gets a role. Otherwise, the server might not start, or strangers might be able to sign in.

The document service is a service that verifies agent tokens, and those tokens have new claims after 0.17.0. Its rules must be updated for them. If they aren't, a deny rule on the `sub` claim lets tokens through.